**Q: Personal AI assistants have always just borrowed my permissions for Drive, GitHub and my calendar. Why didn't Anthropic do the same for Claude Tag?**

Anthropic gives two reasons why this "act as the user" model breaks down for Claude Tag, which places Claude in shared team channels. The first is increasing agent autonomy. Agents now schedule their own tasks for later and respond to events long after the person who asked has logged off. The second is multiplayer teams. Picture a channel where three engineers and a PM are debugging together, all steering Claude. No single person's permissions would be the right choice all of the time. Claude Tag therefore uses agent identity, a model in which Claude holds its own admin-provisioned accounts.